**So once I add the Supersql plugin, Claude can connect straight to my own Postgres database if I give it the password, right?**

That's mistaken on both counts. According to the Supersql plugin's listing in the Claude marketplace, your own databases need the Supersql app installed on your Mac, and Claude cannot reach them without that app. Adding the plugin alone does not give Claude a route to them. On the password, the listing states: "It never asks for a password." What you can do in Claude free and with no account is check, fix, convert and explain SQL, and ask questions of CSV, Excel, Parquet or SQLite files.